**Bash tool timeouts in Claude Code cloud sessions**

The Bash tool's default timeouts govern the commands Claude runs in an Anthropic-hosted Claude Code cloud session, because the cloud environment doesn't set a command timeout of its own. By default, Claude waits 2 minutes for a foreground command such as a build, an install, or a test run. Claude can ask for a longer wait of up to 10 minutes.